**Log line `not yet due for renewal; skipping`**

`not yet due for renewal; skipping` appears in the renewal log of a Claude Enterprise MCP tunnel when the server certificate has more than 30 days left. The run leaves the renewal for later. A run that does renew the certificate prints a different line, `certificate renewal completed successfully`. Both messages apply to the setup component's renewal on Helm and on Docker Compose.